# Questions about Claude Tag's silence and notices in shared Slack channels

These answers concern Claude Tag, which is Claude in Slack, in channels shared across more than one Slack workspace.

**Claude says nothing in our shared channel unless we mention it, and then it refuses. Why?**

When the reply is "This channel is shared among several Claude workspaces, so Claude cannot respond here.", Claude posts it in only two situations: someone mentions Claude directly, or someone addresses it in a thread it already joined. Every other message in that channel goes unanswered.

**We saw a notice about default settings once and not since. Did the channel's own settings start working?**

No. The notice beginning "This channel is open to more than one Slack workspace" is posted about once a month in each channel it applies to, rather than with every reply. A reply that arrives without the notice is still running under your Claude organization's defaults.

**Who can change those defaults, and where?**

A Claude organization owner can. The place is Claude Tag settings, at `claude.ai/admin-settings/claude-tag`, which the notice itself links to.

**One workspace in the channel isn't paired to any Claude organization. Why do we see the same notice?**

The "open to more than one Slack workspace" notice covers that case too. Besides channels whose workspaces all belong to your Claude organization, it appears in a channel shared with an unpaired workspace. In such a channel, people from the unpaired workspace may be able to use Claude under your organization.